In October 2025, a research coordinator at a company on a business Claude plan wanted Claude to search her team's chat history while she worked in the Claude app, and she needed to know what had to happen first. The feature was the Slack connector, which links a Slack workspace to the Claude apps so Claude can search and reference Slack messages. At its launch on October 1, 2025, Anthropic made it available to Claude Team and Enterprise plan customers who had installed Claude in the Slack app. Two steps followed in order. An admin first had to enable the connector for the organization. Then she could set it up herself in the "Connectors" tab of her Claude settings.